**Scheduling a Zoom series that repeats at a fixed time**

To set up a meeting that repeats at a fixed time through the Zoom REST API, the meeting object says when it starts (`start_time`), how long it lasts (`duration`) and how it repeats (a nested `recurrence` object). The Zoom plugin, kept in Anthropic's knowledge-work-plugins repository on GitHub, demonstrates this in the meeting lifecycle example of its rest-api skill. The `type` nested inside `recurrence` describes the repeat pattern, while the top-level value that marks the meeting as recurring with a fixed time is `type: 8`.

```javascript
const recurringMeeting = {
  topic: 'Weekly Team Sync',
  type: 8,
  start_time: '2025-03-15T10:00:00Z',
  duration: 30,
  recurrence: {
    type: 2,
    repeat_interval: 1,
    weekly_days: '1,3,5',
    end_times: 20
  }
};
```